Round-the-clock availability and sub-second responses matter for an assistant that merchants talk to while it performs multi-step analysis. For Shopify's Sidekick, which used Claude Sonnet 4.5 when Anthropic wrote its case study on Shopify, both came from combining Claude with cloud infrastructure, according to that case study. Availability is helped by the fact that multiple Anthropic models are hosted by the provider Sidekick runs on, Google Cloud.